The preserved-thinking 400, the rejection of a request whose history was edited before a replayed thinking block, has a first-use cutoff on Bedrock and Vertex. With `prefix_mismatch_behavior` unset, it applies to accounts and projects that first used Claude there on or after August 31, 2026. Accounts and projects that started earlier might or might not get it. This rule covers models other than Claude Opus 5.6, Claude Sonnet 5.6, Claude Fable 5.2, Claude Mythos 5.2 and Claude Mythos 5.1.